**Q: I assumed prompt caching on the Claude API always means attaching a marker to individual content blocks. Can I just switch it on for the request?**

Yes. The agent code in the Claude Cookbook guide "Cost Optimization on the Claude API" (August 9, 2026) enables prompt caching, which reuses tokens on later turns instead of reprocessing them, by passing `cache_control={"type": "ephemeral"}` as a top-level parameter of the Messages create call. With the Anthropic Python SDK:

```python
r = client.messages.create(
    model=model,
    max_tokens=4096,
    system=system,
    tools=tools,
    messages=messages,
    cache_control={"type": "ephemeral"},
)
```

The same agent has a separate option that puts `cache_control` on a system prompt block as an explicit breakpoint.